**Q: We restricted a plugin to a small group of members. Does that keep Claude from loading it in Slack through Claude Tag?**

Not reliably. If the plugin is in a Claude Tag Bundle, which gives Claude tools in the Slack channels and workspaces it's attached to, it can keep loading even though its installation settings limit it to a group of members. The same is true when the settings make it `not_available`.

Stopping it means removing it everywhere it was added: from your Bundles and from the other places it's attached in claude.ai. Even then, a session that's already running might keep it. Bundle removals can go through the Claude Tag API, which is in beta and for Claude Enterprise organizations only.